# Worked Example: Changing How Claude Cowork Tasks Start

Priya owns a Claude Team organization. As an owner she decides who can use Cowork, where its tasks run, and which actions need approval. Her members see **Chat** and **Cowork** as separate options, so the legacy settings apply. Had **Chat and Cowork unified** been turned on, she would follow the separate setup for the unified Claude experience.

Her goal is to stop new work from starting in **Automatically approve** mode, where Claude keeps going without asking about each step, while leaving the mode available. She opens **Organization settings > Capabilities** and finds two settings.

**Allow "Automatically approve" mode** decides whether members can use the mode at all. It is on by default, and turning it off removes the mode from members' selectors. (Organizations that have enabled HIPAA check *Unified Claude Coverage for HIPAA customers* for this one.) Priya leaves it on.

**Start new tasks in "Automatically approve" mode** decides whether new chats and tasks can begin in that mode. It stays on unless an owner turns it off or the first setting is off. Priya turns it off.

The results differ by case:

- New chats and tasks can no longer start in the mode by way of this setting.
- Scheduled tasks are unaffected.
- Omar, who had already picked a mode, is unaffected.
- Any member can still switch modes within a session.

On an Enterprise plan the starting point would differ. Even with the second setting on, new tasks outside the Cowork side panel in Chrome still start in **Manually approve**.